**Q: Can you break down `ant auth login --profile admin --admin` piece by piece? I'd like to know the side effects before pasting it.**

```bash
ant auth login --profile admin --admin
```

This `ant` CLI command signs you in to a Claude Console organization with organization-wide admin access, and it requires the admin role. `--profile admin` puts the sign-in under its own separate profile, named `admin`. `--admin` adds the `org:admin` scope to whatever scopes a sign-in already requests; it doesn't replace them.

The side effect to watch is that `admin` becomes the CLI's active profile, and your other shells use the active profile too. Until you switch back to your previous profile, clients in those shells that rely on the active profile, the `ant` CLI among them, can run as an admin.